**A colleague's config has a Mythos model writing status notes on Claude Platform on AWS. Should I approve the pull request?**

Ask for a different model first. Claude Platform on AWS lists no Mythos model for progress updates, the short notes between tool calls: Claude Mythos 5.2 and Claude Mythos 5.1 are both absent.

The beta on that platform runs through the Messages API and covers seven models. Three are Fable versions (Claude Fable 5.2, Claude Fable 5.1 and Claude Fable 5), two are Opus versions (Claude Opus 5.6 and Claude Opus 5.5), and two are Sonnet versions (Claude Sonnet 5.6 and Claude Sonnet 5.5). If the project has to use Mythos on an Amazon platform, Amazon Bedrock (bedrock-runtime) lists both Mythos versions for the beta, and Amazon Bedrock lists Claude Mythos 5.1.